A ski resort's snow-report writer has to run untouched from December 2026 through April 2027, because its only developer is away for the season. She needs to know whether the model behind it, Claude Opus 5, could be withdrawn in midwinter.

The model's lifecycle status answers this. Claude Opus 5 is Active (legacy): a newer Opus model exists, yet Claude Opus 5 remains available. It was released on July 24, 2026, and its retirement will come not sooner than July 24, 2027. The whole ski season falls before that date, so requests can keep using `claude-opus-5`.

"Not sooner than" marks the earliest possible retirement and promises nothing beyond that day. The off-season is therefore a sensible time for her to consider migrating to Claude Opus 5.6, the current Opus model.